Rosa drives a delivery van and does almost everything on her Android phone. She uses Claude between stops to draft messages to customers, and she has decided to pay for a subscription, but she has no laptop with her and assumes that she must wait until she gets home.

She doesn't have to wait. The Claude Pro plan can be bought directly inside the Claude for Android app, and the subscription is completed as an in-app purchase. Rosa opens the app, opens the side menu and taps the gear (or her initials or photo) at the bottom. In Settings she taps "Upgrade" on the "Want more Claude?" card, taps "Pro," chooses monthly or annual billing and taps "Get Pro plan." If a "Claude Pro" card appears instead, its button starting with "Get Pro plan" leads to payment. Following the payment instructions finishes the purchase.